An administrator of Claude Desktop on 3P can have a local MCP server's environment variables computed at startup by a script whose stdout is a JSON object:

```json
{"TICKETS_TOKEN": "abc123"}
```

The printed values beat anything in the entry's `env` map and stay cached for `envHelperTtlSec` seconds. The setting that names this script is `envHelper`, on a `stdio` entry of `managedMcpServers`. It applies without approval when set by an MDM profile, the local configuration file or the Enterprise Admin Console. Delivered by a bootstrap server, it waits for user approval unless machine-scoped device management supplied that server's address, a default that `trustBootstrapDelivery` overrides.